# Design Note: Per-Task Model Routing in a Document Processing Route

**Context.** An operations dashboard built on the Claude API has a document processing route with a single queue. Three kinds of work pass through it: classifying each incoming file, drafting client updates, and writing RFP responses.

**Decision.** The endpoint picks a Claude model per task instead of using one model for everything.

| Task | Model | API model ID |
|---|---|---|
| Classify every incoming file | Claude Haiku 4.5 | `claude-haiku-4-5` |
| Draft client updates | Claude Sonnet 5 | `claude-sonnet-5` |
| Write RFP responses | Claude Opus 5 | `claude-opus-5` |

**Why Haiku classifies.** Every file that arrives must be classified, which makes this high-volume, low-complexity work. Haiku is built for that category, along with extraction and routing. It is the fastest and lowest-cost tier, and it favors speed and cost efficiency over maximum intelligence.

**Why Sonnet drafts updates.** Sonnet combines intelligence, speed and cost in a balanced way, which suits most production work. Client updates are assigned to it as the route's everyday drafting job.

**Why Opus handles only RFP responses.** Of the three core model families (Opus, Sonnet and Haiku), Opus is the most capable, and its strengths include nuanced writing, complex analysis, deep reasoning and multi-step coding. It is also the slowest and the highest cost of those three, so the route limits it to the one task that calls for it.

**Result.** One queue and one endpoint serve three models, and the `model` value is chosen according to the task at hand.